**`disableDesktopLocalSessions` needs `sshHostAllowlist`**

`disableDesktopLocalSessions` turns off on-device Code sessions in Claude Desktop on 3P (third-party), and it should be set together with `sshHostAllowlist`, the list of hosts for which SSH sessions are turned on. While that list allows no host, Code has nowhere to start a session. An SSH connection to `localhost` counts as local. Other names for the same device are not treated that way, and they are blocked only by leaving them out of `sshHostAllowlist`.